**Q: To reject a spend limit increase request in the Claude API, I send a DELETE on the request's ID, correct?**

That is not how rejection works. The Claude API calls the action "deny", and it is a `POST` to a `/deny` path under the request:

```
POST /v1/organizations/spend_limit_increase_requests/{spend_limit_increase_request_id}/deny
```

This endpoint denies a pending spend limit increase request, identified by the `spend_limit_increase_request_id` in the path. It mirrors the approve endpoint, which uses the same method and path but ends in `/approve`. The Increase Requests resource has four endpoints in all: list and get use `GET`, while approve and deny use `POST`. A denial made through this call counts as a `decision` resolution.